An on-call runbook for a beekeeping advice service needs one entry for every reason the Claude API can give when a cached prompt isn't reused. Cache diagnostics supplies that list. Prompt caching only works when a prompt's beginning is byte-for-byte identical to a recent request. When a request carries `diagnostics.previous_message_id`, the API compares it with that earlier request, and the response may include a `cache_miss_reason`, a union discriminated by `type`. Six values exist: `model_changed`, `system_changed`, `tools_changed`, `messages_changed`, `previous_message_not_found` and `unavailable`.

The runbook also needs one warning. Each response names only the earliest divergence, so a second problem can sit hidden behind the first. The engineer should fix the reported cause, send the requests again, and see whether a different type appears. The feature is stable on the Claude API and on Claude Models on Google Cloud (Anthropic managed).